**Q: I figured that attaching a Claude Tag Bundle to a brand-new Slack channel would set the channel up in the same step, and that I could do the same for a group DM. Is that how it works?**

No on both counts. Attach Bundle is the Claude Tag API request that attaches a Bundle to a Slack channel or a Slack workspace:

```
POST /v1/organizations/claude_tag/bundles/{bundle_id}/targets
```

The channel or workspace must be set up before you send it. Attaching never sets a channel up, so your new channel has to be set up first and attached afterward.

A group direct message is excluded altogether. It takes no Bundle, and an Attach Bundle request for one returns 400.